**Q: One of our service accounts seems to have a different role in a workspace than it had last week. I searched `platform_service_account_updated` in the compliance feed. Is that the right type?**

Use `platform_service_account_workspace_member_updated` instead; it records a change to a service account's workspace membership role. The Claude Compliance API's feed (`GET /v1/compliance/activities`) splits service account events into two groups.

The account's own lifecycle:

- `platform_service_account_created`
- `platform_service_account_updated`
- `platform_service_account_archived`

Its membership in workspaces:

- `platform_service_account_workspace_member_added`
- `platform_service_account_workspace_member_removed`
- `platform_service_account_workspace_member_updated` (the role changed)

```http
GET /v1/compliance/activities?activity_types[]=platform_service_account_workspace_member_updated
```

To trace how the account joined or left a workspace as well, add the `_added` and `_removed` membership types to the same `activity_types[]` filter.